**External storage for our org: does the Python client cover creating, reading and editing it?**

Yes. The Anthropic Python SDK handles it in the beta namespace, through `client.beta.organization.external_storage`. Calling `create(**params)` sends POST /v1/organizations/external_storage. To fetch one entry, `retrieve(external_storage_id)` sends GET /v1/organizations/external_storage/{external_storage_id}. Edits go through `update(external_storage_id, **params)`, which uses POST on that same ID path. All three return a `BetaExternalStorage` object.

To see the organization's external storage entries together, call `list(**params)`. It sends GET /v1/organizations/external_storage and returns `SyncPageCursor[BetaExternalStorage]`.

```python
storage = client.beta.organization.external_storage.retrieve(external_storage_id)
page = client.beta.organization.external_storage.list()
```